A developer at a recruiting firm runs a résumé-screening agent on Claude Managed Agents and wants to know how large each candidate packet is before handing it over. She looks for a way to measure input size inside Managed Agents and finds none.

Claude Platform's tool for measuring a prompt before it is sent is token counting, and it is not available with Managed Agents. It is offered through the Messages API. She can size a packet by writing it as a Messages API request and passing it to `messages.count_tokens`, here in the Python SDK:

```python
import anthropic

client = anthropic.Anthropic()

response = client.messages.count_tokens(
    model="claude-opus-5-6",
    messages=[{"role": "user", "content": "Summarize this candidate's experience: ..."}],
)

print(response.json())
```

The response holds `input_tokens`, an estimate of the input size for that Messages API request. It is not a measurement of Managed Agents usage.